**The reach of a setup token, and why revoking it is only half the cleanup**

A setup token is the credential that the setup component of a Claude Enterprise MCP tunnel uses. Its power goes to whoever holds it: that person can add a certificate authority (CA) to the tunnel or revoke one, for as long as the token is neither revoked nor expired. A forward proxy that intercepts TLS can read the token, which widens the set of possible holders. A running install has no use for it, so an Owner revokes it under **Setup tokens** on the tunnel's page as soon as setup passes.

Revocation ends the token's power but leaves its earlier effects in place. If the token was used to add a CA, that CA stays on the tunnel. The cleanup therefore includes an audit: the operator prints the CA fingerprints, and the Owner compares them with the list under **Certificates** on the same page.

The comparison depends on a complete set of fingerprints. Every install of the tunnel counts, including stopped installs and installs that share a cluster or host. On Helm, each fingerprint is printed with that install's own name and cluster context. On Docker Compose, it is printed from that install's own deployment directory. Two details help when matching the lists. An added host uses the CA of its first host, and a forward proxy's CA isn't expected to appear among the fingerprints.

These steps are counted by token. A tunnel that had two setup tokens goes through them twice, and a tunnel for which no setup token was ever created skips them.